**Q: Can I attach an encryption key to a test workspace with Terraform, try it out, then detach it and clean up?**

Don't plan on it. With the Anthropic Terraform provider, attaching a key managed by `anthropic_external_key` to a workspace is one-way, so there is no detach step to come back to.

That limits cleanup. `terraform destroy` deletes the key configuration only while no workspace uses the key, and archived workspaces count as using it. Archiving your test workspace therefore doesn't free the key configuration for deletion.

What you can still do is have Terraform let go of the key. Write a `removed` block for it that contains `lifecycle { destroy = false }`, and Terraform stops managing the key without trying to delete it.